Priya, a marketing analyst, was steering a Claude Code session on her office desktop from her phone during a train ride when a connected claude.ai service asked her to sign in again. She looked for the usual server panel in the app and found nothing to tap.

She was using Remote Control, the Claude Code feature that links claude.ai/code or the Claude mobile app to a session running on your own machine. When a claude.ai connector needs authentication in such a session, the `/mcp` panel isn't available from the mobile app or the web. The way through has two parts. First, get the authorization link from a terminal on the machine where the session runs, for example over SSH:

```bash
claude mcp login "claude.ai Slack" --no-browser
```

Then open the printed link on whichever device you're holding, which in Priya's case was her phone.